`ending_date` is an optional query parameter on the Claude API's Get Activity Summaries endpoint, `GET /v1/organizations/analytics/summaries` (Claude Enterprise plan, `read:analytics` scope). It is a UTC date in YYYY-MM-DD format and is exclusive, so the named day is left out of the results. The latest permitted value is today. When omitted, it defaults to the most recent available day + 1, which makes the final entry cover the most recent available day. The span from `starting_date` to `ending_date` may be at most 366 days.